The Claude connector observability dashboard breaks down a connector's usage by product. Owners of connectors published in Claude's directory can compare tool calls across Claude, Claude Code, Cowork and more, which helps them understand where users are engaging. Anthropic made the dashboard available in public beta on June 8, 2026. Connectors themselves are built on the Model Context Protocol (MCP).